A request involving Zoom can be sent to Zoom APIs, to Zoom MCP (Model Context Protocol), or to the two together, and someone building an integration has to pick among these three routes. Help with that decision comes from the general skill of the partner-built Zoom plugin for Claude, published in Anthropic's knowledge-work-plugins repository on GitHub. The guide in that skill that covers the choice is titled "APIs vs MCP Routing".